**What removal from Claude Tag deletes**

To remove a channel from Claude Tag is to delete two things: the channel's sessions and the channel's memory. Neither comes back, because a removal has no undo. Claude Tag is Claude acting as a teammate in Slack, answering in a thread when mentioned. Scripts built on the Claude Tag API, a beta limited to Claude Enterprise organizations, should treat removal as a final step and confirm the target channel before they run it.